The scope of zero data retention (ZDR), the arrangement under which Anthropic does not store prompts and responses at rest after returning a response (barring legal or misuse-related needs), is a single organization. It is not an account-wide property. Creating another organization under the same account produces one without ZDR, and the Anthropic account team has to enable it separately for each new organization.